**Primary thread: where subagent blocks are mirrored**

The primary thread in a multiagent Claude Managed Agents (beta) session receives more than its own events. When a subagent produces a blocking event, such as a custom tool call or a tool call that needs confirmation under a permission policy, the server cross-posts that event to the primary thread. A client reading the primary thread can see from it that a subagent is waiting for an answer.